"Why can't I give this one a proper name or pick who belongs to it?" asks the founder of a crossword-hint app while tidying her Claude Platform organization. Everything so far has run in the space that was there from the start, and she wants to call it "hints-prod" and limit it to two colleagues.

That space is the default workspace, which every Claude Platform organization has. Renaming, archiving and deleting are all unavailable for it. It also has no member list of its own: who can access it follows from each member's organization role.

What she wants is an additional workspace, which an organization admin creates. Members, service accounts, Developer API keys and resource limits can be assigned to an additional workspace, so she adds her two colleagues there. The default workspace remains in the organization alongside it.